**An order for archiving everything after a Managed Agents run**

One worked teardown for Claude Managed Agents waits for the session to go idle and then archives five resources: session, environment, agent, credential, vault. The credential precedes the vault that stores it because archiving a vault does not archive its credentials automatically. This Python sequence comes from the Claude Cookbook's Managed Agents production tutorial of April 8, 2026. Its waiting step uses `wait_for_idle_status`, which is imported from the cookbook's own `utilities` module, while the archive calls use the `beta` namespace of the Anthropic SDK.

```python
# from utilities import wait_for_idle_status; client = Anthropic()
wait_for_idle_status(client, session.id)
client.beta.sessions.archive(session.id)
client.beta.environments.archive(env.id)
client.beta.agents.archive(agent.id)
client.beta.vaults.credentials.archive(credential.id, vault_id=vault.id)
client.beta.vaults.archive(vault.id)
print("archived")
```